**Setting up the `claude_agent_sdk` project**

The `claude_agent_sdk` project in Anthropic's claude-cookbooks repository, which holds the Claude Agent SDK recipes, is set up with three commands that clone the repository, enter the directory and sync the uv environment:

```
git clone https://github.com/anthropics/claude-cookbooks.git
cd claude-cookbooks/claude_agent_sdk
uv sync
```

The resulting uv environment provides a single kernel on which every notebook runs. A notebook whose first cell installs its own requirements is not tied to it and also runs on any other kernel.